# Code review: a file-activity report built on the Compliance API

This Python function summarizes parsed activities from the Claude Compliance API feed, `GET /v1/compliance/activities`.

```python
def summarize(activities):
    rows = []
    for a in activities:
        if a["type"] == "claude_file_access_failed":
            rows.append(("denied", a["filename"]))
        elif a["type"] == "claude_file_exported":
            if not a.get("destination_confirmed"):
                continue  # nothing was sent
            rows.append(("exported", a["filename"]))
    return rows
```

**The `continue` drops real exports.** `destination_confirmed` says whether the destination confirmed receiving the whole file. False means that some or all of the file was sent and the destination may have kept it, so the comment is wrong. The field is also set only when `export_destination` is "connector", along with `mcp_server_id` (the tagged ID of the connector, or MCP server) and `size_bytes` (the file's size in bytes). As written, the test can skip exports to other destinations too.

**Both `filename` reads should go.** On `claude_file_access_failed` the field is deprecated, must not be used and is always empty, since the display name is intentionally omitted. On `claude_file_exported` it is deprecated and no longer populated. Where `claude_file_id` is present, the Compliance API files endpoint resolves the name. Sandbox and desktop exports have no file ID, so the code must tolerate its absence.

**A row is not a file.** Downloading several files at once is one `claude_file_exported` activity. The type covers exports to external storage and downloads through a Claude app from a chat's sandbox (the person's own chat or a shared one), while a download by file ID is recorded as `claude_file_viewed`.

Revised export branch:

```python
elif a["type"] == "claude_file_exported":
    rows.append((
        "exported",
        a["export_destination"],
        a.get("claude_file_id"),
        a.get("mcp_server_id"),
        a.get("size_bytes"),
        a.get("destination_confirmed"),
    ))
```

The denied branch should record `a["claude_file_id"]`.